**Q: I've built on Zoom Meetings before, so I assume that with Zoom Video SDK I call an API to create the session first and then let people join. Correct?**

No, Video SDK differs from Zoom Meetings here. The Video SDK authorization reference in the partner-built Zoom plugin for Claude says that sessions are not pre-created and that no API call is needed beforehand. Each user joins with a JWT (JSON Web Token) containing a `tpc` claim, which is the topic or session name. The session is created automatically when the first participant joins with that `tpc` value. If nobody has yet joined with `"game-lobby-5"`, for instance, the first person whose token carries that topic brings the session into existence.